**Q: I know about Rate chats on Claude Team and Enterprise plans. Where do I switch off feedback for Anthropic's Workbench?**

For the Workbench, navigate to **Settings -> Privacy** and disable feedback there. That page is available only to Org Admins, so a person without that role needs an Org Admin to make the change.

The path and the required role both differ from the control that you already know. On a Claude Team or Enterprise plan, a Primary Owner or Owner uses the **Rate chats** setting under **Organization settings > Data and Privacy** to stop members from sending thumbs up/down feedback. For Workbench feedback, the location is **Settings -> Privacy** and the role is Org Admin.